"Nothing is left to continue" is what Claude is instructed to tell a user who tries to resume a stopped Claude Security scan after its metadata file has disappeared, and Claude stops once it has said so. The file in question is `scan-meta.json`, expected in the `runDir`, the run directory of the stopped `Workflow` call. The check belongs to `continue-scan.md`, the resumption recipe in the Claude Security plugin for Claude Code.